Class 8, "Duplicate key", is the last of the eight mismatch classes in the Claude for Manufacturing data-consolidate skill, which sorts join failures between a plant's datasets. Its reference gives two examples: the same production work order appearing twice with different quantities, and the same lot number attached to two different parts. The class is detected when a key shows up more than once on a side of the join where it should be unique.